**Where the AWS region goes when adding a vault credential**

A team that works through AWS does not point its credential request at `api.anthropic.com`. It places its region inside the host name, between `aws-external-anthropic.` and `.api.aws`, and follows it with the path for the target vault. With the shell variables `$AWS_REGION` and `$VAULT_ID`, the address for the POST request becomes:

```
https://aws-external-anthropic.$AWS_REGION.api.aws/v1/vaults/$VAULT_ID/credentials
```

That is how a Managed Agents vault credential (beta, header `anthropic-beta: managed-agents-2026-04-01`) is created on Claude Platform on AWS.